Priya, a backend engineer, was asked to add tracing to her team's tool server and found a design proposal on the subject. She wanted to know whether she could treat it as the rulebook.

The proposal was SEP-414, "Document OpenTelemetry Trace Context Propagation Conventions", a Standards Track proposal for the Model Context Protocol (MCP) created on 2025-04-25. It reached Final status, and it is kept as a historical record of the design as it was accepted. Protocol changes made after finalization do not appear in it.

Priya can read SEP-414 to understand why OpenTelemetry trace context travels in the `_meta` field. For the requirements her server must meet, she should check the current MCP specification and its changelog, which are authoritative.